An organization that operates under zero data retention cannot use every Claude model by default. Two models that it cannot use without express authorization from Anthropic are Claude Fable 5.2 and Claude Mythos 5.2. The reason is that both of them require data to be retained for 30 days. Before such an organization plans around `claude-fable-5-2` or `claude-mythos-5-2`, it needs that authorization from Anthropic or 30-day retention.